Two hours after an elevator-maintenance firm swapped out a leaked token-signing key, the incident lead wants to know what must be confirmed before the ticket is closed. The new public keys are online and the servers have restarted.

With agent identity in self-hosted Claude Managed Agents, checks remain on both sides. On the firm's side, each server's log should show the new key's ID as `signing_key_id`.

The other side is the receivers, the MCP servers or gateways that verify the agents' tokens. A receiver goes on accepting the leaked key until it gets the new key set. The lead asks each receiver's owner to do three things:

1. Fetch or paste the new key set now.
2. Confirm that every instance has dropped the leaked key.
3. After that, revoke each session or credential that was issued for the firm's tokens.